# Architecture decision record: hand-written loop or SDK tool runner

**Context.** Our Python service drives Claude Managed Agents sessions (beta, header `managed-agents-2026-04-01`). Tool calls reach us as `agent.custom_tool_use`, `agent.tool_use`, or `agent.mcp_tool_use` events. A session can pause when the agent calls a custom tool, which we execute, or when a permission policy wants confirmation. It continues once all blocking calls are resolved.

**Option 1: a basic loop.** It iterates over the stream and branches on each custom call's `evaluated_permission`. `call_tool` and `approved_by_user` are our own helpers.

```python
def send(e):
    client.beta.sessions.events.send(session.id, events=[e])

with client.beta.sessions.events.stream(session.id) as stream:
    for event in stream:
        if event.type == "agent.custom_tool_use":
            run = event.evaluated_permission == "allow"
            if event.evaluated_permission == "ask":
                run = approved_by_user(event.name, event.input)
                send({"type": "user.tool_confirmation", "tool_use_id": event.id,
                      "result": "allow" if run else "deny"})
            if run:
                send({"type": "user.custom_tool_result", "custom_tool_use_id": event.id,
                      "content": [{"type": "text",
                                   "text": call_tool(event.name, event.input)}]})
        elif (event.type == "session.status_idle"
              and event.stop_reason.type != "requires_action"):
            break
```

An `allow` call runs immediately. An `ask` call is confirmed first, and approval alone doesn't finish it, because we must still run the tool and return the result. A denied call gets no result from us, since the server answers it.

The loop has known gaps. It has no handling for dropped streams or restarts, and it sends no confirmations for built-in or MCP tools. It also runs a tool whose call closed while someone was approving it, for instance after an interrupt or another client's denial.

**Option 2: the SDK's tool runners.** They exist for Python, TypeScript, and Go, and they reconnect for you.

**Decision.** The basic loop stays for local experiments. For production we evaluate the Python tool runner first.